Shorter, longer, warmer, or more formal answers from Claude Fable 5.2 come from prompting. A support bot that should reply in a few friendly sentences, for example, needs that expectation written into its instructions. Developers sometimes reach for a different control, the one that ranges from `low` to `max` and governs thinking, tool calls, turn time, and token use. That control is effort, and it barely changes the length of the assistant's responses.